A product manager at an established software vendor is drafting a roadmap and asks how a company that uses AI internally might also change what it sells. Canto, whose digital asset management software helps organizations organize, find, and share brand content, offers one answer through its CEO, Wain Kellum. In Anthropic's "Voice of the CEO" interview about Canto's use of Claude, he called the company's internal changes the backdrop for a broader product shift. "Today, thousands of organizations use our software to get things done," he said. Canto is moving toward software that customers simply tell what they want, "with many tasks completed without anyone ever asking." Kellum described this as a direction Canto is heading, and he said the two efforts run in parallel: "We're rebuilding how we operate and rewriting what we sell at the same time."